An engineer at a car-rental marketplace has changed one line of a Go program that bulk-writes vehicle listings with Claude. The submit call now points at `client.Beta.Messages.Batches`, because the next release needs a beta feature. The structs that build the batch are still the old ones, and he needs to know which to rename.

On the beta service of the Message Batches API, the Claude Go SDK uses a `Beta`-prefixed twin of every batch type. Creating a batch involves three of them:

| Standard type | Beta twin |
|---|---|
| `MessageBatchNewParams` | `BetaMessageBatchNewParams` |
| `MessageBatchNewParamsRequest` | `BetaMessageBatchNewParamsRequest` |
| `MessageBatchNewParamsRequestParams` | `BetaMessageBatchNewParamsRequestParams` |

The first is the whole batch, and its beta twin carries the `Betas` field where beta names are listed. The second is one request in the batch. The third holds that request's parameters, and its `Messages` are `BetaMessageParam` values.